`/team-onboarding` is a slash command added in Claude Code 2.1.101. It generates a ramp-up guide for a teammate, and the material it draws on is the user's own local Claude Code usage. It is typed like any other slash command:

```
/team-onboarding
```

The output is a guide intended to help that teammate get up to speed.